**Q: I'm new to this. Is there anything from Anthropic's repos that shows how an Android app should get into a Zoom meeting?**

Yes. Anthropic's knowledge-work-plugins GitHub repository includes a partner-built Zoom plugin, a Claude plugin for planning, building and debugging Zoom integrations. Its Meeting SDK skill contains an example document called the Android Join/Start Pattern, found at `partner-built/zoom-plugin/skills/meeting-sdk/android/examples/join-start-pattern.md`. The document has three parts. One lists the steps for joining a meeting as an attendee, another lists the steps for starting a meeting as a host, and the last gives guardrails. Those guardrails cover keeping the secret out of the app, normalizing meeting identifiers and handling SDK callbacks without blocking the UI.